Beta features are off the table for the team behind a fleet-maintenance agent on Claude Mythos 5.2, yet they need to tell the model how many repair bays are free after a parts lookup. Turn-scoped system messages in the Claude API need the beta `mid-conversation-system-clear-at-2026-08-21`, so the team uses the fallback.

The reminder goes in as a `text` block placed after the `tool_result` blocks, in the same user message. Older reminders remain in their messages even when their numbers are stale, because Mythos 5.2 acts on the newest one. Leaving them matters for preserved thinking, the check that compares each `thinking` block with the conversation that produced it: deleting or rewording an earlier copy is an edit, and it invalidates the thinking that follows. On Sonnet 5.5, a reminder in this form or any other should not follow every tool result.